The `agent_identity` section of the self-hosted Claude Managed Agents settings file configures the signed tokens that name agents:

```yaml
agent_identity:
  issuer: https://agents.example.com
  key_file: /run/cma-server/agent-identity/signing-key.pem
  direct:
    audiences:
      - audience: https://mcp-gateway.example.com
        urls:
          - https://mcp-gateway.example.com
```

Each `audience` names one receiver (an MCP server or gateway) as an `https://` URL. Its `urls` are the URL prefixes of the MCP servers that can receive a token for it. The receiver's hostname also goes in `mcp.allowed_hostnames`.